The `v1.x` branch is the planned maintenance home for the existing Model Context Protocol (MCP) Inspector, which lives on the `main` branch of `modelcontextprotocol/inspector`. The Inspector V2 Working Group charter sets the end of Q2 as the target for moving the existing Inspector from `main` to `v1.x` and officially deprecating it. Inspector V2, the redesigned replacement, is being merged to a different branch, `v2/main`.